Automatic tool execution does not rule out streamed output in the Anthropic Java SDK. A multi-turn exchange with Claude can arrive as a separate `StreamResponse` per turn while the tool runner goes on running the tools. Each tool must examine its own input, because invalid JSON does not stop a call from running (only calls truncated by `max_tokens` are described as skipped). The method that combines the two features is `streaming()` on the runner.

```java
toolRunner.streaming()
```